Cache keys for Claude API prompt caching are byte-exact. Each key is derived from the rendered prompt, read up to a breakpoint, which is a position marked with `cache_control`. One differing byte at position N invalidates every breakpoint at positions >= N. Typical sources of such a difference are a timestamp, a JSON key that appears in a different order, and a different tool in the tool list. Two prompts with the same meaning but different bytes ahead of a breakpoint do not match at that breakpoint.